"You" (or "Your") in the Claude for Financial Advisors Contributor License Agreement (CLA), v2.2, means the copyright owner, or a legal entity authorized by the copyright owner, that is making the agreement with Anthropic. For legal entities the definition groups related parties together. The entity making a Contribution and all other entities that control it, are controlled by it, or are under common control with it are considered a single Contributor.